Months after signing a contributor agreement, an engineer at a software company rereads his employment contract and learns that his employer has rights to work he believed was his alone. He asks whether he needs to tell anyone.

If he signed the Claude for Financial Advisors Individual Contributor License Agreement v2.2, he does. In Section 8 (Notification), the contributor agrees to notify Anthropic, PBC "of any facts or circumstances of which you become aware that would make these representations inaccurate in any respect."

The representations are the statements he made by accepting the agreement. In Section 4 he represented that he is legally entitled to grant the license, with permission, a waiver, or a separate Corporate CLA where an employer holds rights. His discovery bears on that statement, so if it makes the representation inaccurate in any respect, Section 8 has him notify Anthropic, PBC.